At an architecture firm on Claude Enterprise, a developer is writing a cleanup utility. It should list old conversations and uploaded drawings, show them to a reviewer, and remove the ones the reviewer marks. She has to tell the owner which permissions to put on the key.

The utility calls Compliance API content endpoints, which need a Compliance Access Key created in claude.ai. Two scopes matter here. Reading requires `read:compliance_user_data`, which covers these endpoint families: chats, files, projects, project attachments, sessions, users, and group members. Deleting requires `delete:compliance_user_data` as well.

Her request should therefore name both scopes, one for the listing step and one for the removal step. A version of the utility that only displays chats and files would need just `read:compliance_user_data`. A Console Admin API key is no substitute, since it returns a 403 on these endpoints.